**The `base64` image source**

The `base64` source type embeds image data in a Messages API request. The `image` block's `source` has a `type` of `base64`, a `media_type` such as `image/jpeg`, and the encoded string in `data`. Place the block in the `user` message's `content` array alongside a `text` block. In Python, `base64.standard_b64encode(...).decode("utf-8")` produces the string.

```python
import anthropic
import base64
import httpx2

image_url = "https://platform.claude.com/docs/images/vision-example.jpg"
image_data = base64.standard_b64encode(httpx2.get(image_url).content).decode("utf-8")

message = anthropic.Anthropic().messages.create(
    model="claude-opus-5-6",
    max_tokens=1024,
    messages=[
        {
            "role": "user",
            "content": [
                {
                    "type": "image",
                    "source": {
                        "type": "base64",
                        "media_type": "image/jpeg",
                        "data": image_data,
                    },
                },
                {"type": "text", "text": "What is in the above image?"},
            ],
        }
    ],
)
```